**Getting transcript timelines and playback URLs from Zoom**

Transcript timelines, summary segments, next-step segments, playback URLs, and recording metadata are the kinds of recording-oriented data that the Zoom plugin's zoom-mcp skill gathers with one Zoom MCP server tool. Given a meeting UUID or a recording ID as `meetingId`, that tool, `get_recording_resource`, retrieves the recording resources, and it forms the second step of the skill's recording-oriented retrieval path.

```text
get_recording_resource
  meetingId: "MEETING_UUID_OR_RECORDING_ID"
```